Whether copyright subsists in a work is a multilateral matter under Berne, but how that copyright gets enforced depends on the jurisdiction. Required notice elements, counter-notice mechanics and liability for misuse all differ materially between DMCA §512 and the notice-and-action regimes of other jurisdictions. Examples include Art. 16 of the EU Digital Services Act, the UK Online Safety Act and the India IT Rules 2021. This distinction and these three examples come from the jurisdiction assumption in `/ip-legal:takedown`, the takedown skill of the ip-legal plugin in Anthropic's claude-for-legal repository.